Keeping the user in control of changes to a design is the stated reason for a preview-and-approve flow: an edit is previewed and approved first, and only then committed. The Canva plugin's listing in the Claude plugin marketplace says this flow applies to all edits. The listing also describes existing Canva designs being changed through a safe transaction-based protocol, which belongs to the plugin's edit skill, one of its six specialized skills.